The stakeholder-summary skill belongs to the commercial-legal plugin in Anthropic's claude-for-legal GitHub repository. It takes a contract review that is already complete and translates it into a summary that a business stakeholder will actually read. The output is not a legal memo. The skill describes it as a two-minute answer to "can I sign this and what do I need to know," and it covers three things: whether the business owner can sign, what the catch is, and what they need to do.